# Worked example: reading a long Claude Code transcript

A Claude Enterprise organization with a finite retention period fetches a Claude Code terminal session from the Compliance API's local session messages endpoint, oldest first. Several records have a `provenance` object, which flags anything other than verified captured content.

**The opening placeholder.** The transcript begins with a message containing these fields:

```json
{
  "provenance": {"type": "content_unavailable", "reason": "retention_elapsed"},
  "content": []
}
```

The session's earliest calls have aged out, and this single record stands for them. Retained messages come after it. Had every call expired, the endpoint would have returned 404 Not Found.

**An assistant message marked `client_asserted`.** It opens with a bracketed explanatory `text` block flagged `truncated: true`. The client supplied the message as history, and no captured response matched it, so who wrote it is unverified.

**An empty assistant turn with reason `client_aborted`.** The client canceled or dropped the connection before the response completed. Whatever partial output had streamed to the client is absent. Only assistant turns receive this reason.

**Two `synthetic_marker` records midway.** The endpoint generated both. The first shows where the client compacted its history. The second appears because retention is finite and the compacted history included assistant messages. Suppose the client sent user A, assistant B, user C, assistant D and user E as its new content. A through D are withheld, since D is the last assistant message. E is shown, and the session continues after it.

**An empty message with reason `oversize`.** This message alone exceeded the per-message size bound. It still occupies its place in the transcript, with an empty `content` array.

Three `content_unavailable` reasons appeared here. The other two are `not_captured` and `cmek_key_revoked`, the second of which is reserved and not currently returned.